**`mcp_egress_blocked_error` and the `amount` error in the Daily brief quickstart**

`mcp_egress_blocked_error` at the start of a Daily brief run on Claude Managed Agents means that `environment.yaml` lost this line:

```yaml
allow_mcp_servers: true
```

A second common failure, `400 invalid value for string field amount`, concerns the budget. The amount must be a quoted string, in cents, so the quickstart's $5 per-run budget is written as `"500"`.